A revenue operations manager named Priya is writing a short guide for new sales hires. She needs to list which ready-made commands they get once Claude is connected to the company's Apollo.io account, and what each one is for.

The Apollo plugin for Claude Code and Cowork ships with three skills. Each skill chains multiple Apollo APIs into a complete workflow, so one command carries a task through several steps:

- `/apollo:enrich-lead` takes a name, LinkedIn URL or email and returns a full contact card with email, phone, company intel and next actions.
- `/apollo:prospect` takes a plain-English description of an ICP (ideal customer profile) and returns a ranked table of enriched decision-maker leads.
- `/apollo:sequence-load` finds leads, enriches them and bulk-loads them into an outreach sequence, handling deduplication and enrollment.